**Rule first, runner second**

No Claude Code self-hosted runner should start ahead of the egress rule that covers it, the rule that restricts what the runner reaches when it uses the public beta self-hosted Agent Proxy. Target the rule with a tag, account, or pod selector belonging to the runners, and hand every runner the proxy's address plus its hosts entry at each start. To see whether a runner directly on a VM has the rule loaded with the proxy's address in it, list the `claude_runner` table:

```bash
sudo nft list table inet claude_runner
```